**Two Claude guides mention customer support. Which one do I read?**

*I run support engineering and only have time for one this week.*

Decide by what you want Claude to do, because the two Claude Platform use-case guides address different jobs. The ticket routing guide gives best practices for using Claude to classify customer support tickets and route them at scale. The customer support agent guide is about building intelligent, context-aware chatbots with Claude to enhance support interactions.

If your problem is getting a high volume of tickets categorized and sent to the right place, read ticket routing: https://platform.claude.com/docs/en/about-claude/use-case-guides/ticket-routing

If you want a chatbot that talks with customers, read customer support agent: https://platform.claude.com/docs/en/about-claude/use-case-guides/customer-support-chat